**Q: I'd love to avoid writing a script just to authenticate telemetry from Claude Desktop on 3P. Our users already have a token for inference, so can the export reuse that?**

It can. Set `otlpAuthMode` to `inference-credential`, and Claude Desktop on third-party (3P) sends the user's own inference bearer token to the telemetry collector as the credential:

```json
{
  "otlpAuthMode": "inference-credential"
}
```

Check who runs the collector first. This mode suits only a collector that your organization operates itself, since the collector is sent each user's own inference token. For a collector that someone else operates, use the other credential key, `otlpHeadersHelper`, which you set to the full path of a script on the device that prints the headers as a JSON object.